In a busy newsroom group chat, an editor asks the bot a question and the long answer arrives in several pieces. Only the first piece is attached to her question, and the rest get mixed in with other conversation.

That is the default behavior of `replyToMode` in the Telegram plugin for Claude Code, which controls threading when a long response is split into chunks. With `first`, the default, only the first chunk is threaded under the inbound message. With `all`, every chunk is threaded under it. With `off`, all chunks are sent as standalone messages. To keep each piece tied to her question, the editor sets:

```
/telegram:access set replyToMode all
```